**Every flagged message we've pulled has `read_reason` of `safeguards_review`. Safe to reject anything else in validation?** We like strict schemas here.

Don't reject it. Anthropic can add new `read_reason` types to the Safety Cases API, which is in beta as part of the Compliance API. Today's reads may look like this:

```json
{ "read_reason": { "type": "safeguards_review" } }
```

The same caution covers two more fields of a message read: `actor`, which records the sender, and `content_unavailable_reason`, which sits inside `details`. Each of them can gain types that your code has never seen. Give all three a fallback branch that accepts the unknown type, so a new value doesn't stop you from saving a Safety Case's flagged message before it expires.